An office manager who isn't a lawyer has a draft of the board's meeting record that no attorney has seen. She has booked a call with one and doesn't know what to raise.

For a non-lawyer in that position, the board-minutes skill in the corporate-legal plugin of Anthropic's claude-for-legal repository supplies a five-part brief. It covers what was decided (resolutions, votes, who was present) and what the draft captures versus what is still a placeholder. It lists open questions, meaning any flagged attendance, quorum or conflict notes.

The brief also names what could go wrong: misstated resolutions, missing disclosures, quorum defects and privilege leakage in discussion summaries. Its last part gives questions for the attorney. She should ask whether the discussion depth is right for this board's practice, whether exec-session notes are properly segregated, and whether any items need more documentation.